**How to fill in the data-context-extractor skill template**

The data-context-extractor skill, part of the data plugin in Anthropic's anthropics/knowledge-work-plugins repository, includes a template for generating a data analysis skill tailored to one company. These steps cover several of its parts and its Customization Notes.

**Step 1: Complete the frontmatter.** Substitute the company, the warehouse type and three primary use cases:

```markdown
---
name: [company]-data-analyst
description: "[COMPANY] data analysis skill. Provides context for querying [WAREHOUSE_TYPE] including entity definitions, metric calculations, and common query patterns. Use when analyzing [COMPANY] data for: (1) [PRIMARY_USE_CASE_1], (2) [PRIMARY_USE_CASE_2], (3) [PRIMARY_USE_CASE_3], or any data questions requiring [COMPANY]-specific context."
---
```

**Step 2: Insert the dialect.** Put the warehouse type in the SQL Dialect heading, then copy in the appropriate dialect section from `sql-dialects.md`.

**Step 3: Link the reference files.** Knowledge Base Navigation directs readers to detailed table documentation. Add a row for each domain that points to its own file, such as `references/[domain1].md`. The table also carries `references/entities.md`, which holds entity definitions and relationships, and `references/metrics.md`, which holds KPI calculations and formulas.

**Step 4: Make the content concrete.** The Customization Notes ask for specificity on the grounds that "Generic advice is less useful than specific column names and values". They also ask for real examples, so sample queries should use actual table and column names.

**Step 5: Clean up.** Fill every placeholder so that no `[PLACEHOLDER]` text is left. Delete unused sections; the notes' example is removing a dashboards section when the company has no dashboards. Use tables and code blocks liberally to keep the result scannable.